Two colleagues at a small game studio are trying out a voice assistant, one on a Mac and the other on an Ubuntu workstation, and neither can get audio to play. Both are running the voice assistant from the ElevenLabs <> Claude cookbook in the anthropics/claude-cookbooks repository. The cookbook traces playback failures and errors like `ImportError: PortAudio library not found` to dependency issues, and it gives each of them a different command to install PortAudio and FFmpeg.

On macOS:

```bash
brew install portaudio ffmpeg
```

On Ubuntu or Debian:

```bash
sudo apt-get install portaudio19-dev ffmpeg
```

The PortAudio package name differs between the two: it is `portaudio` on macOS and `portaudio19-dev` on Ubuntu/Debian. After installing, each colleague reinstalls the Python dependencies with `pip install -r requirements.txt`.